**Office hours: "My agent pauses before every GitHub call"**

A student brought this Python code, written for Claude Managed Agents (beta) on the Claude API:

```python
agent = client.beta.agents.create(
    name="GitHub Assistant",
    model="claude-opus-5-6",
    mcp_servers=[{
        "type": "url",
        "name": "github",
        "url": "https://api.githubcopilot.com/mcp/",
    }],
    tools=[
        {"type": "agent_toolset_20260401"},
        {"type": "mcp_toolset", "mcp_server_name": "github"},
    ],
)
```

She asked first what the URL was for. It is the endpoint of a remote server that implements the Model Context Protocol (MCP), the standardized protocol the MCP connector uses to give an agent external tools, data sources and services. Amazon Bedrock handles this differently, with AgentCore Gateways in place of server URLs. The other item in `tools`, `agent_toolset_20260401`, is the built-in toolset, and it can sit beside an MCP toolset.

Her main complaint was the pausing. Nothing was broken. An `mcp_toolset` has the permission policy `always_ask` unless configured otherwise, and that policy requires user approval ahead of each tool call. The default policy is different on Amazon Bedrock.

She had also noticed that the agent could use far more GitHub tools than she expected. With neither `default_config` nor `configs` present, all tools the server exposes are enabled. To narrow the set, she replaced the second `tools` item:

```python
{
    "type": "mcp_toolset",
    "mcp_server_name": "github",
    "default_config": {"enabled": False},
    "configs": [
        {"name": "get_issue", "enabled": True},
        {"name": "list_issues", "enabled": True},
    ],
}
```

Now only those two tools are on, and tools the server operator introduces later stay off until she reviews and enables them.